A DevOps engineer is writing a nightly cleanup job that compares the Claude plugins in his organization with those his pipeline published, then removes the extras. The removal call is the Claude API's beta Delete Plugin endpoint:

```
DELETE /v1/organizations/plugins/{plugin_id}
```

It permanently deletes the Plugin and every version it holds, exactly as when an administrator deletes it in claude.ai. Its reach includes Plugins belonging to the organization and those belonging to a member, even a member who has since left the organization. His planned rule is the one Anthropic's API documentation warns against: "Do not delete a Plugin only because your pipeline did not create it: a member or an administrator might have added it in claude.ai." An unfamiliar Plugin may be a colleague's work, and deletion is permanent.